To learn how to evaluate a prompt written for Claude, a developer can follow Claude Academy lessons that walk through a typical evaluation (eval) workflow, generate test datasets and run the eval. Grading gets two separate lessons, one on model based grading and one on code based grading. All of this sits in the "Prompt evaluation" section of the course "Building with the Claude API".